A property-management portal written in PHP passes tenant messages through a typed `send()` function before they reach Claude. Since the upgrade, every call to it fails with a type error, and a check that filtered message objects by class now finds none.

The cause is a change in the Claude API PHP SDK for API version `2026-10-21`: each role has its own class, and no object is a `MessageParam` any more. `instanceof MessageParam` evaluates to false, and PHP throws a `TypeError` wherever a parameter or return type names `MessageParam`. The developer fixes the signature by listing the user, assistant and system classes:

```php
// Before
function send(MessageParam $message): void {}

// After
function send(UserMessageParam|AssistantMessageParam|SystemMessageParam $message): void {}
```

Return types and `instanceof` checks need those three class names as well.